**Forum answer: "Do I need a new Java client for every conversation I trace?"**

*The question:* My app uses the Anthropic Java SDK with OpenTelemetry. I want the `CONTENT` content mode, my own tracer provider, and a conversation ID on each Messages API call. Do I rebuild the client per conversation?

*The answer:* One client is enough, because the SDK splits tracing settings into two levels. The tracer provider and the content mode apply to the whole client and belong in `OpenTelemetryOptions`. The conversation ID applies to one call and belongs in `OpenTelemetryRequestOptions`, which sits inside `RequestOptions`.

Build the client once. Begin with `OpenTelemetryOptions.fromEnv()` so that the options `fromEnv()` read are kept. Note the two entry points: `envOptions.toBuilder()` for top-level options and `envOptions.traces().toBuilder()` for the trace options nested within them.

```java
var envOptions = OpenTelemetryOptions.fromEnv();
var client = AnthropicOkHttpClient.builder()
    .fromEnv()
    .openTelemetry(envOptions.toBuilder()
        .tracerProvider(tracerProvider)
        .traces(envOptions.traces().toBuilder()
            .contentMode(OpenTelemetryContentMode.CONTENT)
            .build())
        .build())
    .build();
```

Then tag each call. `client.messages().create` accepts request options as a second argument after your message `params`:

```java
var message = client.messages().create(params, RequestOptions.builder()
    .openTelemetry(OpenTelemetryRequestOptions.builder().conversationId("conv_42").build())
    .build());
```

You will notice `openTelemetry(...)` in both snippets. The name is shared by the client builder and the `RequestOptions` builder, but the first receives `OpenTelemetryOptions` and the second receives `OpenTelemetryRequestOptions`. Replace `"conv_42"` with the ID of the conversation that the call belongs to.